**`claude-fable-5-2` as an advisor**

`claude-fable-5-2` works as the advisor for every executor model in the advisor tool, a beta feature in which one model (the executor) receives advice from another (the advisor). You can keep your current executor and change only the advisor's `model` to this ID. A Claude Fable 5.2 advisor returns its advice encrypted, so any code that reads the advice text needs review before the change.